When Claude asks to run a function, something has to execute it, return the result, and continue the conversation. A developer of a Ruby fitness-coaching app would rather not maintain that back-and-forth herself.

The tool runner in the Anthropic Ruby SDK automatically handles the tool execution loop. It lives in the beta namespace, at `anthropic.beta.messages.tool_runner`. The `tools` argument takes instances of `Anthropic::BaseTool` subclasses, hence the `.new` below.

```ruby
anthropic = Anthropic::Client.new

class VolumeInput < Anthropic::BaseModel
  required :weight, Float
  required :reps, Float
end

class Volume < Anthropic::BaseTool
  input_schema VolumeInput

  def call(set)
    set.weight * set.reps
  end
end

anthropic.beta.messages.tool_runner(
  model: Anthropic::Model::CLAUDE_OPUS_5_6,
  max_tokens: 1024,
  messages: [{role: "user", content: "What's my volume for 60 kg at 8 reps?"}],
  tools: [Volume.new]
).each_message { |message| puts message.content }
```

The `each_message` block receives each message, and here it prints the content.